# How to Get a Working Deal Model from Claude

Building a financial model with Claude comes down to connecting data platforms, identifying the deal, and receiving spreadsheets. The steps below use a growth equity investment in a healthcare SaaS company called MediTech Solutions.

1. **Connect your data platforms.** Open the connector library in your Claude settings. Connectors give Claude access to outside tools. For this deal, enable S&P Global, Daloopa, and Box. Turning on Web Search is optional and lets Claude bring in current market context.

2. **Point Claude to the deal.** Be specific about parameters, key questions, and timeline:

```
I'm evaluating MediTech Solutions (healthcare SaaS) and need a complete investment analysis.

Deal structure: $75M growth equity stake at 3.6x ARR entry, exit at 7.0x in year 5.
Current metrics are $50M ARR growing 35% with 18% EBITDA margin.
```

Continue by naming what to pull from each platform, such as historical financials from Daloopa, comparables from S&P Global, and the IC template from Box.

3. **Receive the spreadsheet.** Claude returns working spreadsheets for financial analyses. Download the file, review the assumptions, and edit it in Excel, where the formulas remain intact.

**Going further.** Claude for Financial Services layers expanded services over these data connections. Besides the connections themselves, it offers specialized Skills for institutional-grade analysis and frameworks, for example in valuation or financial analysis, along with expert implementation support in the form of tailored onboarding, training, and best practices.